A market researcher asks the Browser Automation Demo to collect text from a large retail site, and the clicks and page loads keep failing. He cannot tell whether his setup is broken or the site is the cause.

The README for `browser-use-demo`, part of Anthropic's claude-quickstarts repository, covers failing browser actions in its troubleshooting notes. It points out that some websites may have anti-automation measures. It then recommends two steps: try simpler websites first to test functionality, and check the browser view to see what is happening.

He can point the demo at a plain page and repeat an action such as `navigate`, which goes to a URL, or `get_page_text`, which extracts all text content from the page. The browser view comes from the demo's VNC/NoVNC server, which gives visual access to the browser running in the Docker container.